# On-call runbook: Claude Code sessions get no on-demand runner

**Scope.** This runbook covers a Claude Code self-hosted environment (public beta, Team and Enterprise plans) that uses on-demand runners. The runner executes cloud sessions on your hosts, and the orchestrator starts runners as sessions queue.

**`ClaudeOrchestratorSessionsWaiting` (warning).** For 10 minutes, the count of sessions waiting for a runner has been above the threshold, which is 0 unless someone changed it.
1. Break `claude_code_self_hosted_orchestrator_spawn_hooks_total` down by result.
2. Look for runner workloads that don't start.
3. If the alert fires only because some session is always waiting, move its `> 0` above your usual number.

**`ClaudeOrchestratorQueueWaitHigh` (warning).** Too many queue waits have been long.
1. See whether `ClaudeOrchestratorDisconnected` is firing.
2. Check `claude_code_self_hosted_orchestrator_spawn_hooks_total` by result.
3. Check `claude_code_self_hosted_orchestrator_spawn_hook_duration_seconds`.

**`ClaudeOrchestratorAbsent` (critical).** Prometheus has scraped no orchestrator in the namespace for 5 minutes:

```yaml
- alert: ClaudeOrchestratorAbsent
  expr: absent(claude_code_self_hosted_orchestrator_connected{namespace="claude-runners"})
  for: 5m
  labels: {severity: critical}
```

While the orchestrator is down, no on-demand runner starts and sessions wait.
1. Inspect the orchestrator workload.
2. If the workload is running, inspect its scrape target.

**When alerts clear on their own.** A resolved warning does not prove recovery. `ClaudeOrchestratorSessionsWaiting`, `ClaudeOrchestratorQueueWaitHigh` and the orchestrator's sample alert rules read metrics that the orchestrator itself serves, so every one of them goes quiet within about 10 minutes of the orchestrator going down. `ClaudeOrchestratorAbsent` is the alert that reports that outage.